Each night a car dealership group runs an agent that rewrites hundreds of vehicle listings, with a spending cap on every run. In the morning some batches are half done, and the developer compares listings by hand to guess which runs hit the cap and which ones ended outright.

Two webhooks in Claude Managed Agents (beta) replace that guesswork:

```
session.budget_reached
session.status_terminated
```

The first reports a session that has reached its budget. The second reports a session that has terminated. Subscribing to both lets the dealership's dashboard mark the two cases separately.

If budget alerts come earlier than expected, check the units: a Managed Agents budget's amount is in cents, so `"500"` means $5. Verify the signature on each webhook delivery, and since a delivery can be missed, also list sessions on a schedule.